An installer script for print-on-demand storefront software asks each customer where secrets are kept, then generates settings for a self-hosted Claude Managed Agents server. Its author needs to know which fields are shared and which depend on the answer.

The `secret_store` block, which sends the secrets of agents' vault credentials to a secret manager, always has a `type` and a `prefix`, the name prefix reserved for the server. One more setting gives the location:

| `type` | Location setting | Example `prefix` |
|---|---|---|
| `aws_secrets_manager` | `region` | `cma-server/prod/` |
| `gcp_secret_manager` | `project` | `cma-server-prod--` |
| `azure_key_vault` | `vault_url` | `cma-server-prod--` |
| `hashicorp_vault` | `address` | `cma-server/prod/` |

For Google Cloud, the script should ask for the project ID, not the project number. For HashiCorp Vault, it must also set exactly one login method: `approle`, `kubernetes`, or `token_file`.